Reviewing a teammate's change that sends Claude apps gateway telemetry to Google Cloud, Anders sees the Google address and the credential setting in place. Nothing in the file says where the metrics come from or which instance produced them.

Google requires a location and an instance for metrics, so the change is incomplete. Three labels belong under `telemetry.resource_attributes`, the `gateway.yaml` key for fixed telemetry labels: `cloud.region`, `service.instance.id`, and `gcp.project_id`. With placeholder values, the block looks like this:

```yaml
telemetry:
  forward_to:
    - url: https://telemetry.googleapis.com
      auth: { google: {} }
  resource_attributes:
    cloud.region: your-region
    service.instance.id: your-instance-id
    gcp.project_id: your-project-id
```

Anders also confirms that `listen.public_url` is set, since sessions get the labels only then. Exporting with Google Cloud credentials needs Claude Code v2.1.284 or later on the gateway server.